Loading one particular profile's Claude API credentials in C# does not require unsetting environment variables first. In the Anthropic C# SDK v13, a profile requested by name outranks `ANTHROPIC_API_KEY` and `ANTHROPIC_AUTH_TOKEN`, so its credentials come back with either variable present. The call that behaves this way is `AnthropicCredentials.Resolve` with its `profile` argument:

```csharp
// Returns the credentials of the "work" profile
AnthropicCredentials.Resolve(profile: "work")
```